An application with two fixed requirements, a Mythos model and the ability to add system instructions after the first turn, can cross two platforms off its shortlist. Microsoft Foundry (hosted on Azure) names no Mythos version for mid-conversation system messages. Claude Platform on AWS names none either, and switching there from the Messages API to Managed Agents does not change that. On both platforms, every Claude Mythos version (5, 5.1 and 5.2) is unlisted for the feature.